A polling job that looks only at modification times can miss a new restriction or ban on an end customer's Claude Platform user profile. The dependable approach is to save `enforcement_status` and `enforcement_actions` each time you read a profile, then compare the next reading with what you saved. The field to leave out of that logic is `updated_at`, because a change in either enforcement field doesn't reliably change it.